To keep its own operations small, a meeting-notes startup intends to have every client supply the storage and encryption key for Claude safety data. It seems like less to run.

Anthropic recommends the opposite default for Enterprise Frontier Safeguards (EFS), which is in beta for customer traffic on select models. The startup should hold the key and bucket itself, and a customer holds them only when that customer needs their own.

More than hosting effort rides on the choice. The bucket receives Sealed Safety Data, which means encrypted copies of prompts and responses. Who holds it determines whether a customer might see parts of the startup's prompts. It also sets whom a key or bucket failure affects. Review duty follows the bucket as well, since the holder's team handles Safety Cases. A customer who holds their own key and bucket must also be eligible for EFS.